Failure messages from a synthesizer maker's C++ test suite are packed with type names such as `vector<float>`. The firmware developer has a Python loop on the Claude Messages API that runs slow tests in the background, and he plans to hand Claude the raw report once a run ends.

This design uses async tools: the loop answers a slow call with a running result first and delivers the final result later. What a real background tool prints, a test report included, counts as untrusted, so its angle brackets should be escaped before the text goes into a `tool_result`. Anthropic's Python example returns a fixed string and marks the spot with a comment:

```python
def run_tests(package: str) -> str:
    if stop.wait(timeout=10):
        raise RuntimeError("The test run was stopped.")
    # Real output is untrusted: escape its angle brackets.
    return f"{package}: 227 passed, 1 failed (test_login)"
```

Here `stop` is a `threading.Event`. When he replaces the fixed string with real output, he escapes every `<` and `>` at that point.